**`/competitive-brief` and the `competitive-analysis` skill**

`/competitive-brief` is a slash command in Anthropic's Product Management plugin that researches competitors and creates a competitive analysis brief. The brief contains feature comparisons, positioning analysis, and strategic implications. A related skill in the plugin, `competitive-analysis`, covers feature comparison matrices, positioning analysis, and win/loss analysis. Both are part of the plugin published in the anthropics/knowledge-work-plugins repository.